**OpenAlex connector: what results contain**

The OpenAlex connector for Claude returns every result from the OpenAlex scholarly index with a common set of details, according to its listing: title, authors, venue, year, citation count, field-weighted citation impact, open-access link and abstract. The listing calls these results "ready to cite." Full records go further and include every author with affiliations and ORCID (a researcher identifier), funding, topics and citations by year.